Perseus Vault, a Claude marketplace plugin that gives Claude durable memory across sessions, includes encryption at rest using AES-256-GCM. The encryption is enabled by default, and the plugin's listing attaches a condition to that default: it applies to fresh installations. A new install of Perseus Vault therefore starts with encryption at rest already switched on.